An undergraduate on a summer research placement can see her sequencing files sitting in a folder, yet the analysis insists it cannot find them. Her list of samples refers to each file by a short location relative to where she happens to be working.

The message she is getting is a "No such file" error, and the nextflow-development skill from Anthropic's bio-research plugin (in the knowledge-work-plugins repository) addresses it in its troubleshooting reference for nf-core pipelines. The reference gives two steps. One is to use absolute paths in the samplesheet, the file that lists the samples, meaning full paths that begin at the root of the file system. The other is to verify that each file exists:

```bash
ls /path/to/file
```

She rewrites the samplesheet entries as absolute paths and runs `ls` on each one before launching again.